# Decision guide: who handles which work

This guide sorts software work according to the findings and predictions of Anthropic's 2026 Agentic Coding Trends Report.

**Is the task easy to verify or low-stakes?** Historically, these were the tasks engineers tended to delegate to AI. A quick script to track down a bug is the report's example.

**Is it conceptually difficult or design-dependent?** Engineers were more likely to keep such work or to go through it collaboratively with AI instead of handing it off entirely. The report notes that these habits are shifting quickly as models improve.

**Is it a review of large-scale AI-generated output?** The report predicts that agentic quality control will become standard. Organizations will use AI agents to analyze code for security vulnerabilities, architectural consistency and quality issues that would overwhelm human capacity.

**Is it routine verification or something unusual?** Oversight is expected to move from reviewing everything to reviewing what matters. Intelligent systems handle routine verification and escalate genuinely novel situations, boundary cases and strategic decisions for human input.

**Is there uncertainty or potential business impact?** Trend 4, "Human oversight scales through intelligent collaboration," predicts agents that flag the uncertainty and elevate the decision. Learning when to ask for help, with humans entering the loop only when required, is described as perhaps the most valuable capability development of 2026. The report adds: "This isn't about removing humans from the process—it's about making human attention count where it matters most."

**How large is the job?** The report associates a single agent, which processes tasks sequentially in one context window, with minutes-to-hours tasks. It lists sequential bottlenecks, blind spots from a single perspective, scope limited by the context window and general-purpose reasoning as that design's traits. Multi-agent teams are associated with days-to-weeks projects, parallel processing, diverse views that catch issues, distributed context capacity and role-specific specialties.